Two `for await` loops, one inside the other, are the shape of streaming combined with tool use in TypeScript on the Claude API. The outer loop advances once per message in the tool conversation, and the inner loop reads the stream events that belong to that message. The object being iterated comes from `client.beta.messages.toolRunner`, the beta tool runner of `@anthropic-ai/sdk`, created with streaming switched on. In the code, `getWeather` is a `betaZodTool` tool and `messages` is the conversation array.

```typescript
const runner = client.beta.messages.toolRunner({
  model: "claude-opus-5-6",
  max_tokens: 64000,
  tools: [getWeather],
  messages,
  stream: true,
});
for await (const messageStream of runner) {   // one per iteration
  for await (const event of messageStream) {  // that iteration's events
    // handle event
  }
}
```